**TCP keep-alive and `http_client` (Anthropic Python SDK)**

TCP socket keep-alive is an option that the Anthropic Python SDK sets for its connections to the Claude API. Its purpose is to reduce the impact of idle connection timeouts, which occur on some networks that drop connections after a period of inactivity. A developer can override the setting by passing a custom `http_client` option to the client.